**Leadership wants a spreadsheet of who is using Claude for Government and roughly what it costs. Can I get that without building anything?**

A tenant administrator can get it from the **Analytics** page of the Claude for Government tenant admin portal. The page shows usage and estimated spend, and you can view those figures by organization, member, product, or model. It also lets you download the figures as CSV files. For a report on which offices use the service most, look at the numbers by organization, and for individual use, look by member. Label the spend column carefully, because the amounts are estimates.